A Claude Enterprise organization can find out whether a plugin marketplace would sync into claude.ai before connecting it. When the marketplace lives in a public GitHub repository, the Plugins API call for this dry run is Validate Plugin Marketplace Repository, at `POST /v1/organizations/plugin_marketplaces/validate_repository`; nothing gets connected or saved. When what is on hand is a `.zip` of the marketplace directory, Validate Plugin Marketplace Archive is the endpoint to use instead. Claude Console organizations and organizations with HIPAA readiness enabled cannot use the Plugins API.